**Q: A teammate told me the Grafana Cloud plugin for Claude has tools for alert rules and alert routing, and not just a lookup. Is that true?**

Your teammate is right. Among the tools on the plugin's Claude marketplace listing are two with "manage" in their names, `alerting_manage_rules` and `alerting_manage_routing`, and a third alerting tool called `get_alert_group`. Those names match how the listing describes the Grafana Cloud plugin, which connects Claude to your Grafana Cloud stack so that it can "act on dashboards and alerts". The short summary at the top of the listing likewise includes managing dashboards and alerts, next to querying metrics, logs, and traces.